A sales rep named Jonas taps the sound wave symbol in the Claude app on his company phone and gets a message telling him to update the app. Voice mode, Claude's spoken conversation feature, needs a recent version of Claude for iOS or Claude for Android. The usual fix is to update the app and then try voice mode again. Jonas's phone is different: his employer manages the app, so the step for him is to ask the IT team to update it. The wording on screen will not always match, either. In CarPlay, or on a very old version of the app, a different error may appear instead of the update message.